# Troubleshooting: a remote screen share shows nothing in a Zoom Video SDK app on Windows

**Symptom.** A C++ app calls `subscribeWithView` for a remote participant's screen share, and the call fails or the window displays nothing.

**A cause to check.** The Windows Video SDK guide in the Zoom plugin for Claude describes a common mistake with this result. The app calls `GetShareCanvas()` on the `IZoomVideoSDKUser` object and then `subscribeWithView(hwnd, aspect)` on the returned canvas. According to the guide, this won't work for remote screen shares, since the user object's method gives no access to the active share stream.

**Where the right object comes from.** The guide requires the `IZoomVideoSDKShareAction*` that the callback provides. It arrives as the third parameter of `onUserShareStatusChanged`, after `IZoomVideoSDKShareHelper* pShareHelper` and `IZoomVideoSDKUser* pUser`, in a class that inherits from `IZoomVideoSDKDelegate`. The guide's example leaves the callback immediately when `pShareAction` is null, and otherwise queries `pShareAction->getShareStatus()` and `pShareAction->getShareType()`.

**The fix.** Replace the user-based lookup with one on the share action, where `shareWindow_` is the target window handle:

```cpp
// Get the share canvas from the ShareAction (NOT from the user!)
IZoomVideoSDKCanvas* shareCanvas = pShareAction->getShareCanvas();
if (!shareCanvas) {
    return;
}

ZoomVideoSDKErrors ret = shareCanvas->subscribeWithView(
    shareWindow_,
    ZoomVideoSDKVideoAspect_Original
);
```

**Checks to confirm.**

- The canvas comes from `pShareAction->getShareCanvas()`, spelled with a lowercase `g`, and not from `GetShareCanvas()` on the user.
- The canvas pointer is tested for null before use.
- The return value is compared with `ZoomVideoSDKErrors_Success`, which indicates that the subscription succeeded.